"Approved for technician visit" is the entire note that a home appliance repair service injects after its diagnostic tool reports back. A human dispatcher makes the call, and the backend passes it to Claude as a system message placed right after the tool results. The service uses the Messages API and is moving to Claude Opus 5.6.

This pattern needs one edit during the migration. When a system message that follows tool results carries a decision or a handoff note, add an introductory line to it. The dispatcher's verdict should no longer arrive bare; a line that introduces it comes first. The step holds for every starting model, whether an earlier Opus model or Claude Sonnet 5 or later. Integrations that never send decisions or handoff notes in a system message after tool results have nothing to change for this step.